*Microsoft Corp. v. i4i Ltd. P'ship*, 564 U.S. 91 (2011) is cited in the `/claim-chart` skill of Anthropic's claude-for-legal repository for the rule that patent invalidity must be shown by clear and convincing evidence. One of the skill's patent-mode guardrails tells Claude to state that standard on the invalidity chart itself. The skill adds a warning: "Prima facie in a chart is not proof at trial."